**Q: I'm new to the Claude Agent SDK and my script works fine without naming a model. Is there any reason to set one for a job that runs every night?**

Yes. When `model` is left out of `ClaudeAgentOptions`, the SDK uses the environment's default model, and that default can change over time. Setting `model` pins the job to a named model, which keeps its cost and review behavior where you set them until you choose to change them. The Claude Cookbook scheduled repository reviewer, a Python recipe for a review agent that runs unattended on cron, pins `claude-sonnet-5`:

```python
from claude_agent_sdk import ClaudeAgentOptions

MODEL = "claude-sonnet-5"

options = ClaudeAgentOptions(model=MODEL)
```